Near the end of its call allowance, a network-troubleshooting agent on the Claude API gets a warning to wrap up. The engineer delivers it by editing the system prompt, and the final turn misses the prompt cache. That warning is a last-call message, which tells the model that its next call is its last, and rewriting earlier content to deliver it stops the cached prefix from matching. It is placed the same way as an elapsed-time clock. One option is a new message, preferably a mid-conversation system message where the model accepts one. The other is the in-message form, which puts the text at the end of each of that turn's tool results. Check the target model first: some models read harness text inside or straight after a tool result as a possible prompt injection.